`idle` is the Claude Managed Agents session status for an agent that has stopped working and is awaiting input. It covers several situations. The agent may be waiting for a `user.message` to continue, it may be blocked until a `user.custom_tool_result` or `user.tool_confirmation` arrives, or it may be paused because the session budget cap was reached. The attached `stop_reason` gives more information about why work stopped.